A bicycle manufacturer's quality team gets a digest of assembly-line defects, produced by a Java service that sends an event to a Claude session. The developer has been noting clock times before and after the step by hand and wants it recorded as a named step that encloses the Claude work.

An OpenTelemetry span, a record of one operation, does this when it wraps the Anthropic Java SDK call. The pattern has three parts. `startSpan()` opens the span, `makeCurrent()` in a try-with-resources block makes it current while the SDK call runs, and `span.end()` in `finally` closes it even if the call throws.

```java
Span span = tracer.spanBuilder("summarize_issues").startSpan();
try (Scope scope = span.makeCurrent()) {
    // ... send the session event ...
} finally {
    span.end();
}
```

`tracer` is the application's OpenTelemetry tracer. With the call placed inside the `try` block, `summarize_issues` contains the SDK span, which contains the API span.